**Does Tribe AI's CEO use Claude herself, or is it just the engineers?**

She uses it herself, through a go-to-market analyst that Tribe AI built with Claude. Jaclyn Rice Nelson said in Anthropic's case study that CEOs can create a lot of chaos for their teams and that she is constantly tempted to send Slack messages asking for things. Rather than sending those requests, she talks to the analyst: "I now just talk to my little agent." She gave the example of heading into an investor meeting with all the data at her fingertips. The purpose, she said, is preserving team focus.